Amazon Bedrock calls for a separate account, and Claude Models on Google Cloud (Google managed) calls for a separate project, when a business serves its own customers with Enterprise Frontier Safeguards (EFS). In these two cases the account or project replaces the external organization that otherwise serves all end customers apart from internal use. A promptable offering and a non-promptable offering can share the same account or project.